Budget pacing, pipeline by campaign and channel comparison are the subjects of three example prompts for a Claude marketing plugin. Pacing appears as "How am I pacing towards my budget and revenue target?", pipeline as "Which campaigns generated the most HubSpot pipeline?", and comparison as "Compare my spend, CPA, ROAS, and revenue across all my marketing channels in the last 6 months" (CPA is cost per acquisition; ROAS is return on ad spend). These prompts come from the claude.com marketplace listing for Funnel.